Homeowners using a renovation-estimate app ask Claude a question, walk off with a tape measure, and return about twenty minutes later. By then the long pricing guide is being billed as new input again.

With prompt caching on the Claude API, each stored prefix has a TTL (time to live). The plain marker gives the default of 5 minutes, which is shorter than the measuring trip:

```json
"cache_control": {"type": "ephemeral"}
```

Adding a `ttl` field extends the entry's lifetime to one hour:

```json
"system": [
  {"type": "text", "text": "<pricing guide>", "cache_control": {"type": "ephemeral", "ttl": "1h"}}
]
```

The `type` remains `ephemeral` in both forms, so `"ttl": "1h"` is the only difference. The longer lifetime raises the price of writing the entry from 1.25× to 2× the base input price.